Reasoning came first and the ruling second when Claude 3.5 Sonnet graded answers from a retrieval augmented generation (RAG) system against reference answers. The model wrote out why an answer did or did not match, then stated its decision, for example `true`. Those two parts sit in the tags `<explanation>` and `<is_correct>`, wrapped in `<content>`:

```xml
<content>
<explanation>...</explanation>
<is_correct>true</is_correct>
</content>
```

This XML layout is the verdict format of the end-to-end evaluation in the Claude Cookbook guide "Retrieval augmented generation", published July 2, 2024.